**Audit procedure: tracing what goes into Claude and what comes out**

Use this procedure on a product built on Claude before serving your own customers (end customers) with Enterprise Frontier Safeguards (EFS) or, on certain models, zero data retention (ZDR). The goal is to label each offering promptable (open-ended instructions and open-ended output) or non-promptable (at least one side reliably limited).

1. **Split the product into offerings.** The label attaches to the offering and not to the product as a whole. A product containing a fixed recap and an open chat has one non-promptable offering and one promptable offering.

2. **Trace the input path.** List everything an end customer can do that reaches Claude. If they can type their own requests, record the instructions as open-ended, and ignore any system prompt you add when making this call. Record them as limited only if end customers click a button, pick an option, or supply content while you alone write the instructions.

3. **Trace the output path.** Ask what an end customer can get back. If Claude can be made to produce almost anything, such as code, essays, or a video of any scene, the output is open-ended. If only what your product allows gets through, such as listings from your catalog or answers about the customer's own bookings, it's limited.

4. **Find the enforcement.** For each side marked limited, name the guardrail in your product that enforces it. If the only evidence is a system prompt, the limit doesn't count.

5. **Record the result.** Two open sides make the offering promptable. One or two enforced limits make it non-promptable.